`/start` is a skill in the Productivity plugin for Claude Cowork. When it runs, it walks next week's calendar and writes a brief for each meeting that combines context with an agenda. It is one of the personal-planning skills that ship with the plugin, and it sits alongside `/task-management`, which handles the prep tasks that result from the briefing.